**Does Anthropic-operated Claude on Google Cloud have audit log types?**

Yes, it does. Consider a platform engineer whose requests go to `claude.googleapis.com`, the host that identifies Claude Models on Google Cloud (Anthropic managed), and who wants to learn which kinds of audit logs the offering defines. The list is part of Anthropic's API reference, sharing a page with the offering's access roles and permissions. The engineer should open the page named "IAM permissions for Claude Models on Google Cloud (Anthropic managed)".